Cancelling a call to the Claude API from Go relies on the language's standard mechanism. In the Anthropic Go SDK, cancellation is context-based, so the first argument of request methods, `client.Messages.New` among them, is a `context.Context`. Configuring the client is a separate matter, handled by functional options that come from `github.com/anthropics/anthropic-sdk-go/v2/option`.

```go
ctx, cancel := context.WithCancel(context.Background())
defer cancel()

message, err := client.Messages.New(ctx, anthropic.MessageNewParams{
	Model:     anthropic.ModelClaudeOpus5_6,
	MaxTokens: 1024,
	Messages: []anthropic.MessageParam{
		anthropic.NewUserMessage(anthropic.NewTextBlock("Name three prime numbers.")),
	},
})
```